**Q: How do I tune compaction, clearing and memory without guessing?**

Set up a test harness. Run your agent under a handful of configs for compaction (summarizing history), tool-result clearing (dropping old tool output) and the memory tool (persistent notes). Plot the token trajectories side by side, then measure what matters to you: task quality, latency, token spend.

The Python agent loop in the Claude Cookbook's context engineering notebook, `run_research_session`, is a simple example. It returns `token_trajectory`, `events` and `tool_counts`. With one run's result stored as `combo_run`, the notebook reads them like this:

```python
peak = max(t for _, t in combo_run.token_trajectory)
n_memory_calls = combo_run.tool_counts.get("memory", 0)
for ev in combo_run.events:
    if ev["kind"] == "compaction":
        print(ev["turn"])
```

In the plots, clearing shows as a step-down and compaction as a larger drop.